A procurement analyst named Tobias is filling in a comparison sheet for his company's software review. One row asks what types of security tooling Claude connects to, and he isn't sure what to enter.

Anthropic's Claude changelog gives him examples. Its 28 integrations with security and compliance tools, all built on the Claude Compliance API, fall into categories such as these four:

- DLP (data loss prevention)
- SIEM (security information and event management)
- identity
- eDiscovery (electronic discovery)

The announcement introduces these categories with the words "such as," so Tobias enters them as examples and not as a complete list. He also adds a note in the same row: when Anthropic announced the 28 integrations, some were in preview or coming soon.